# Pairing notes: moving a cost monitor from PHP to Go

Two developers spent an afternoon rewriting a PHP service that monitors sessions in Claude Managed Agents (beta). They kept these notes.

**Renaming.** The JSON fields `list_cost` and `active_seconds` were `listCost` and `activeSeconds` in PHP, as they are in Java. Go, like C#, uses `ListCost` and `ActiveSeconds`, and it also capitalizes `usage` and `budget` as `Usage` and `Budget`.

**The stale-data alarm was removed.** The old service raised an alert if a minute passed without a `session.usage` event, the event that carries a session's cumulative totals. That assumed a schedule that doesn't exist. The event is tied to idle transitions: one comes right before the session goes idle, for any stop reason, and one comes when a thread pauses at a session budget.

**The kill switch was removed.** The PHP code polled usage and stopped a session that grew too expensive. The Go version sets a session budget, a hard dollar cap at public list rates, and lets the platform enforce it. Consumption is priced continuously, and after the list cost reaches the cap, every thread is held before its next model request.

**The total now comes from the session.** The old report added `listCost` over all threads. That sum excludes the session's running-time cost and combines values that were each rounded separately, so it doesn't match the session's figure exactly. The new report reads `ListCost` from the session's own `Usage`, the authoritative number, and shows thread values only as a breakdown.